**Reference: the Advanced tab of a Claude Tag scope**

In the admin console for Claude Tag (Claude in Slack channels, for Team and Enterprise plans), each scope has its own page. The scopes are the organization-wide Slack page, each paired workspace and each channel. The Advanced tab of a scope's page includes the following settings.

| Setting | What it does | Conditions |
|---|---|---|
| `Claude Tag version` | Holds `New`, or `Inherit` to follow the scope above | `Inherit` appears on workspaces and channels; Team organizations with a single switch on the Slack page lack this setting |
| Auto mode allow rules | Plain-sentence rules that approve in advance actions the permission checker would flag or stop | Rules inherit downward, so each should stay narrow |
| `Environment` | Selects the cloud environment for the scope's sessions | The environment sets the sessions' network access level |
| Channel name rules | Blocked channel patterns keep Claude Tag out of matching channels; auto-join channel patterns add it to new public ones | Present on the Slack page and workspace pages |
| `How should Claude work in channels with guests` | `Restrict`, `Channel only` or `Full access` | The default is `Restrict` |

The guest setting has the most conditions. Under `Restrict`, Claude Tag doesn't reply wherever a guest is present. `Channel only` limits it to what is set directly on the channel. `Full access` allows everything the scope provides, with the exception that workspace search is unavailable while a guest is in the channel. This one setting also governs whether Claude Tag answers in Slack Connect channels, which are shared with another company, and where it has only limited access.